Under invoiced billing, meaning that Anthropic sends your organization invoices, a Sign in with Claude OAuth app (beta) skips the wait that other apps can face. Publishing it from the Claude Console makes it live immediately. Edits made afterward need no review either, whereas an ordinary live app goes back to review for a new name, logo, or homepage.